**Q: When I call GET /api/meetings/:meetingId on the Zoom plugin's dashboard example, what does it save, and what status do I see if Zoom rejects the request?**

On success, the meeting dashboard example (partner-built/zoom-plugin in anthropics/knowledge-work-plugins) saves Zoom's meeting details (`details`) in its in-memory `meetings` Map, with empty `participants` and `events` arrays and `tracking_status: 'active'`. Later webhook events update that record.

```javascript
meetings.set(meetingId, {
  ...details,
  participants: [],
  events: [],
  tracking_status: 'active'
});
```

On failure, the route passes along the HTTP status of the upstream error, and falls back to 500 when the error carries none:

```javascript
res.status(error.response?.status || 500).json({
  success: false,
  error: error.message
});
```